Auto-reload is a Claude Console billing option that adds credits to an organization's purchased balance when it is turned on. It matters for organizations that receive monthly Claude API credits from a Claude Max, Ultra, or Team plan. The plan's included credits are spent first. Once they are used up, requests continue on any purchased credits the organization holds, and auto-reload tops up that purchased balance. Auto-reload looks only at the purchased balance, so it can trigger while included credits remain.